**Camera and share samples for the Zoom Video SDK on Windows**

VSDK_MultiStreamVideo handles multiple video streams with multi-camera support. VSDK_PreviewCameraAndMicrophone provides a device preview for pre-join testing. VSDK_Share2ndCameraAsMultiCam uses a secondary camera for multi-camera sharing, while VSDK_Share2ndCameraAsShareScreenDemo sends camera content as a share. VSDK_ShareScreenPreprocessorDemo applies custom share processing. These five are among Zoom's official Video SDK sample applications for Windows, as listed in the samples guide of the Zoom plugin for Claude.